Record Heartbeat on the Claude API is invoked as a POST with no body. The request records a heartbeat for a work item in a self-hosted environment and carries the Managed Agents beta header, `anthropic-beta: managed-agents-2026-04-01`. The pre-built environment worker in the SDKs and CLI makes this call automatically, and the curl form is:

```bash
curl https://api.anthropic.com/v1/environments/$ENVIRONMENT_ID/work/$WORK_ID/heartbeat \
    -X POST \
    -H 'Content-Length: 0' \
    -H 'anthropic-version: 2026-10-21' \
    -H 'anthropic-beta: managed-agents-2026-04-01' \
    -H "Authorization: Bearer $ANTHROPIC_API_KEY"
```